**Breaking down local sessions per product**

To count Claude Enterprise sessions on users' machines by product, an integration reads one field from each Compliance API session object. Claude Code appears as `claude_code`, Cowork in Claude Desktop as `cowork`, Claude Science as `claude_science`, and the Claude in Chrome built-in chat as `claude_in_chrome`. Microsoft 365 and Google add-ins use `office_agents` values. The breakdown needs a bucket for `null`, which means the product was not recorded, and counts may shift because the latest activity sets the label. The field is `product_surface`.